If you want a Claude Managed Agents session to run its tools on a sandbox provider you already use, check whether that provider has written its own instructions. Vercel, Superserve, Namespace, Modal, GKE Agent Sandbox, Fly.io, E2B, Daytona, Cloudflare, Blaxel, and AWS Lambda MicroVMs each have one. These provider-published documents are the platform guides for self-hosted sandboxes, a beta feature of Managed Agents.